**Q: I administer Claude Code for our team. Can I stop people from loading plugins straight from a local path or a URL at launch?**

Yes, with the managed `disableSideloadFlags` setting. It rejects both `claude` flags that load a plugin for one session without installing it: `--plugin-dir`, which takes a directory, `.zip` archive, or folder of plugins, and `--plugin-url`, which fetches a `.zip` archive from a URL. The setting also rejects folders named in the `CLAUDE_CODE_PLUGIN_DIRS` variable.

With it in place, a user who runs this command doesn't get a session:

```bash
claude --plugin-dir ./my-plugin
```

Claude Code prints that the flag is disabled by your organization's managed settings and exits `1` without starting.